To make a Slack workspace inherit a Claude Tag setting instead of storing its own value, send that setting as null; leaving it out of the request does not clear it, because omitted settings stay unchanged. A request body that names only `instructions`, for instance, does not touch the stored `model`. These partial-update rules belong to Update Slack Workspace, the beta Claude API endpoint at `POST /v1/organizations/claude_tag/slack_workspaces/{id}`.